Before letting her team use an AI tool on customer data requests, a general counsel named Hannah asks one question: could a letter reach a customer without a person reading it first?

The dsar-response skill in Anthropic's privacy-legal plugin (claude-for-legal repository) tells Claude to output a response draft and not send it, because a human reviews and sends. Its order of work for a Data Subject Access Request (DSAR) is fixed. Claude is told to classify the request type, then check escalation triggers, and if any fire, to route the request before proceeding. After that come identity verification, a walk through the systems list, exemption analysis and drafting. The final instruction is to log the DSAR per the house process. Hannah's team therefore keeps both the review and the act of sending.